**I stream events to update my UI, but I also want the complete message object at the end so I can log it. With the Anthropic Ruby SDK, have I lost it once I've looped over the stream?**

It's still there. A `MessageStream` from `client.messages.stream` accumulates the message while you consume it, and `MessageStream#accumulated_message` returns that accumulated `Message` object. The method blocks until the stream has been read to completion. You can also call it after iterating the entire stream with `stream.each`, as in this example, where `anthropic` is your client:

```ruby
stream = anthropic.messages.stream(
  max_tokens: 1024,
  messages: [{role: :user, content: "Say hello there!"}],
  model: :"claude-sonnet-5-6"
)

stream.each do |event|
  case event
  when Anthropic::Streaming::TextEvent
    print(event.text)
  end
end

puts(stream.accumulated_message.to_json)
```